Someone who wants to limit where a workspace's Claude inference may run, without writing API calls, chooses the permitted geos in the **Allowed** dropdown and the fallback in the **Default** dropdown under **Inference geo**, then presses **Save** followed by **Confirm**. The workspace is selected beside the heading first. If the dropdowns are absent or disabled, the person's role might not allow it, so ask an organization admin. All of this is on the Claude Console's Data residency page, `platform.claude.com/data-controls/residency`, or in that section of **Data controls**.